**The `pricing` settings: token prices and hourly runtime**

Under `pricing`, a self-hosted Claude Managed Agents server has two settings that feed the cost calculation for session budgets. `pricing.models` holds each model's token prices. `pricing.session_runtime_per_hour` holds the US-dollar price of one hour of a session's running time, defaults to `"0"`, and can also be set through the environment variable `CMA_PRICING__SESSION_RUNTIME_PER_HOUR`. Whenever a price is written in the YAML settings file, it goes inside quotes: write `"3"` rather than a bare 3.